Explaining why actuals differ from budget, why a figure moved from one period to the next, or why revenue or expenses came in off plan calls for splitting the difference into drivers. Leadership often needs written commentary on those variances too. In Anthropic's anthropics/knowledge-work-plugins repository on GitHub, the finance plugin handles these jobs with a skill named variance-analysis, which pairs the driver breakdown with narrative explanations and waterfall analysis. The skill expects a line item, a period and a basis of comparison, shown in its argument hint as `<line item> <period> vs <comparison>`.